# Glossary: Defined Terms in the Anthropic Terraform Project's Individual CLA v2.2

Section 1 of the Individual Contributor License Agreement (CLA) v2.2 for the Anthropic Terraform project, which is owned and managed by Anthropic, PBC, fixes the meaning of several words.

**You (or Your).** This term names the party making the agreement with Anthropic, PBC: either the copyright owner or a legal entity that the copyright owner has authorized. When a legal entity contributes, it is grouped with every entity that controls it, is controlled by it, or is under common control with it, and the group is considered a single Contributor.

**Control.** For the purpose of that grouping, control has three meanings:
1. the power, direct or indirect, to cause the direction or management of the entity, whether by contract or otherwise;
2. ownership of fifty percent (50%) or more of the outstanding shares; or
3. beneficial ownership of the entity.

**Contribution and Work.** A Contribution is any original work of authorship, including modifications or additions to an existing work, that is intentionally submitted to Anthropic, PBC for inclusion in, or documentation of, any product that Anthropic owns or manages. Those products are called the Work.

**Submitted.** The word covers any form of electronic, verbal or written communication sent to Anthropic, PBC or its representatives. The agreement's examples, which are not an exhaustive list, are electronic mailing lists, source code control systems and issue tracking systems managed by or on behalf of Anthropic to discuss and improve the Work. Communication that the contributor conspicuously marks, or otherwise designates in writing, as "Not a Contribution" falls outside the definition.